**Required fields of an `mcp_oauth` vault credential**

`mcp_oauth` is the `auth.type` for an OAuth credential used with an MCP (Model Context Protocol) server, created through the Claude API's beta endpoint `POST /v1/vaults/{vault_id}/credentials`. Besides `type`, it needs two fields. `access_token` is the OAuth access token sent to the MCP server, 1 to 8192 characters long with no control characters. `mcp_server_url` is the URL of the MCP server that the credential authenticates against, 1 to 2047 characters long.

```json
{
  "auth": {
    "type": "mcp_oauth",
    "access_token": "YOUR_ACCESS_TOKEN",
    "mcp_server_url": "https://mcp.example.com"
  }
}
```